After a merger, a hotel group has a concierge bot on Google Cloud and a staff handbook bot on Microsoft Foundry. A developer drafting a shared feature sheet wants both to show the passages behind their answers, and must fill in the availability and data-retention rows.

Claude's citations feature, which returns supporting passages from supplied documents, has stable status on every supported platform:

- Claude API
- Amazon Bedrock
- Amazon Bedrock (bedrock-runtime)
- Claude Platform on AWS
- Claude Models on Google Cloud (Anthropic managed)
- Claude Models on Google Cloud (Google managed)
- Microsoft Foundry

Both bots are covered, whichever of the two Google Cloud offerings the concierge uses. For the second row, citations is eligible for zero data retention (ZDR), with an exception that belongs on the sheet: restrictions apply to Covered Models.